**Sign-in rules** and **provisioning rules** are the two separate lists of routing rules in Claude for Government, where a routing rule places a matching person in an organization. Sign-in rules run every time a person signs in. Provisioning rules run when the agency's directory creates or updates someone through SCIM, the protocol that pushes users and groups from an identity provider. After a tenant administrator saves a change to a provisioning rule, it takes effect without waiting for the next directory sync.